**How to commit an eval built with `/claude-api build-eval`**

These steps store a finished eval for a Claude app in git, using the recommended option of leaving run transcripts out. The placeholder `<flow>` stands for the name of the flow that the eval measures.

1. **Measure what you have.** Count files and bytes in `.claude/hillclimb/<flow>/` twice, once including the `traces/` directories that hold transcripts and once excluding them. Add the runner and input files from wherever they sit in the codebase. Write the totals as "N files, ~X MB" and "M files, ~Y MB", so that the decision about transcripts is based on real sizes.

2. **Ignore derived and bulk output.** Put these four lines in `.gitignore`:

   ```
   **/traces/
   report.html
   state.json
   trajectory/
   ```

3. **Stage the eval.** Add the runner, the inputs, the grader and `.claude/hillclimb/<flow>/`. The ignore rules from step 2 keep `traces/` from coming along.

4. **Decide whether to bundle a report builder.** Because `report.html` is ignored, anyone who checks out the repo has to rebuild it. For an eval that depends on nothing outside the repo, copy `shared/evals/report/build-report-lite.mjs` from the claude-api skill into the committed eval directory. The script is 15 KB and has no dependencies.

5. **Commit.** Name the flow and the baseline score in the message. For a made-up flow called `ticket-routing` whose first full run scored 0.78:

   ```bash
   git commit -m "Add ticket-routing eval, baseline 0.78"
   ```